**Changing your mind about helping improve Claude**

A decision to let Anthropic use your chats or coding sessions to improve Claude is not fixed. Anyone on a consumer plan, whether Claude Free, Pro or Max, or Claude Code with such an account, stays in full control and may revise their privacy and model improvement choices whenever they want. The place to do so is the privacy settings page, found at claude.ai/settings/data-privacy-controls.